In TypeScript, the reference custom tool loop for Claude Managed Agents (beta) answers tool calls side by side, and it retries a send that fails. Its client is configured with extra retries:

```typescript
const sessions = client.withOptions({ maxRetries: 10 }).beta.sessions;
```

On top of that, its `send` helper waits 10 seconds and tries again after a 408, 409, 429 or 5xx API error. It throws on 401 or 403. It drops the event on other statuses below 500, where a retry can't change the answer, as with an archived session.